Merging is the one step left to you when Claude Code prepares a pull request. Before that point, your work can be committed, your branch pushed, and the pull request opened as you. Claude next runs `/code-review` on the change, then begins a watch, its ongoing checking and fixing of the pull request. This sequence of pull request, review, watch, and merge follows from typing `/ship`.